Scholar Gateway, Wiley's connector for Claude, makes more than 3 million peer-reviewed journal articles available to Claude. That number is not fixed, because additional collections, databases and new articles are added all the time. The connector is in Beta, and at this stage the content it reaches comes from Wiley only. Using it requires a Wiley subscription that allows AI access.